`settings.model` is a String attribute of the `anthropic_beta_claude_tag_slack_workspace` resource in the Anthropic Terraform provider, and it sets the model Claude uses. The value can be the identifier of a model or the name of a model line. In both cases the organization must be entitled to it for Claude Tag. Null clears the attribute.